**Claude Security: role-based access controls**

Claude Security gained role-based access controls in Anthropic's October 21, 2026 release. Admins use them to decide who can view projects, who can triage findings, and who can create projects. This lets an organization open the product to more of the teams that own the code without giving everyone access to create projects. Admins enable Claude Security in the admin console and set who on their team can access it.